A ski-conditions assistant pulls resort pages to report snow depth and open lifts. Most of each page is lodging promotions and navigation text, and all of it lands in Claude's prompt space. Costs rise, and the one useful number is buried.

Dynamic filtering on the Claude API handles this. On February 17, 2026, the web search tool and web fetch tool gained support for it. Dynamic filtering uses code execution to filter results before they reach the context window, the text Claude works from when answering. The stated benefits were better performance and reduced token cost.

Other changes on that date made adoption easier. Code execution became free when used with web search or web fetch, and the web search, web fetch, and code execution tools were all usable without a beta header.